Developers on Claude Platform on AWS, on Claude Models on Google Cloud (Anthropic managed), or on the Claude API can let a faster model ask a more intelligent one for a plan partway through generation. The faster model, called the executor, then continues the task with that advice. Each of these three platforms offers the capability as a beta, under the name advisor tool.